**Q: My first deploy of the Long-Horizon Coding Agent demo failed because the AgentCore execution role didn't exist. In what order do I do things now?**

LEARNINGS.md in anthropics/riv2025-long-horizon-coding-agent-demo solves this IAM role and CDK chicken-and-egg problem with a two-pass deployment.

1. In the AWS console, manually delete the orphaned ECR repository that the failed deploy's rollback left behind.
2. Deploy CDK without the role name, so that the stack can create its other resources:
   ```bash
   make deploy-infra AGENTCORE_ROLE_NAME=""
   ```
3. Create the AgentCore execution IAM role manually, with a trust policy that allows `sts:AssumeRole` for `bedrock-agentcore.amazonaws.com`.
4. Deploy CDK again, this time with the role name, to attach the generated policies:
   ```bash
   make deploy-infra
   ```